# Anatomy of a Successful Claude Messages API Response

A call to `POST /v1/messages` in the Claude Messages API that succeeds with HTTP 200 returns a single JSON object. The sample response for `claude-opus-5-5`, shown here with `usage` shortened, illustrates the layout:

```json
{
  "id": "msg_013Zva2CMHLNnXjNJJKqJ2EF",
  "container": {
    "id": "container_011CpZohnwH4vuy7gazohgSP",
    "expires_at": "2019-12-27T18:11:19.117Z",
    "skills": [
      {"skill_id": "pdf", "type": "anthropic", "version": "latest"}
    ]
  },
  "content": [
    {"citations": null, "text": "Hi! My name is Claude.", "type": "text"}
  ],
  "diagnostics": null,
  "model": "claude-opus-5-5",
  "role": "assistant",
  "stop_details": null,
  "stop_reason": "end_turn",
  "stop_sequence": null,
  "type": "message",
  "usage": {"input_tokens": 2095, "output_tokens": 503}
}
```

Eleven fields sit at the top level: `id`, `container`, `content`, `diagnostics`, `model`, `role`, `stop_details`, `stop_reason`, `stop_sequence`, `type` and `usage`. The object describes itself through `"type": "message"` and `"role": "assistant"`, and its identifier begins with `msg_`.

**The reply.** What the model generated is found in `content`, which is an array of blocks and not a bare string. This sample holds one text block with three keys: `type` is `"text"`, `text` carries the words "Hi! My name is Claude.", and `citations` is `null`.

**The stop fields.** In this sample, `stop_reason` has the value `"end_turn"`. The two other stop fields, `stop_sequence` and `stop_details`, are present but `null`, and so is `diagnostics`.

**The container.** The `container` object has an identifier of its own, which starts with `container_`, together with an `expires_at` timestamp and a `skills` array. Every entry in that array consists of `skill_id`, `type` and `version`. The one listed here is the `pdf` skill, of type `anthropic`, at version `latest`.